A developer of a library catalog assistant finds the wrong workspace ID saved with one of her Claude API logins. Her plan is to hunt down the JSON settings file and fix it in a text editor.

Anthropic's `ant` CLI has a command for this. `ant profile set` edits config keys on a profile, the saved login that `ant auth login` stores. The keys include `workspace_id`, `base_url` and `organization_id`:

```sh
ant profile set workspace_id wrkspc_01... --profile catalog
```

The command works on an existing profile and never creates one. If `catalog` isn't there yet, `ant auth login --profile catalog` is what creates it, and `ant profile list` shows which profiles exist. The edit also leaves already-issued credentials bound as they were, so she runs `ant auth login --profile catalog` again to get a token for the corrected workspace.